Suppose you've written a Claude Code plugin whose code registers event handlers, the kind of plugin called a mod, and you want to run its tests offline. No session has to be open, no sign-in is needed, and no network access is involved. The shell command for the job is `claude plugin test`. Give it the mod's folder, as in `claude plugin test ./first-mod`, or run it from inside that folder with no argument:

```bash
claude plugin test
```